# Designing Multi-Step Slash Commands

Complex automation in Claude Code can be assembled from simple slash commands. The command-development skill, part of the plugin-dev plugin in anthropics/claude-plugins-official, treats this topic in its advanced-workflows.md reference, which pairs design principles with example commands.

One set of principles concerns how commands fit together. Each command should carry a single responsibility and do that one thing well. A composable design lets commands work together easily, standard interfaces keep input and output formats consistent, and loose coupling means that commands do not depend on each other's internals. The reference's "Complete Deployment Workflow" splits a deployment into four commands: an initialize command, `/deployment-validate`, `/deployment-execute` and `/deployment-cleanup`. They coordinate through the file `.claude/deployment-state.local.md`, and the first three each tell the user which command follows. The example is meant to show clean separation of concerns together with state management, sequential execution and error handling.

A second set concerns the design of the workflow as a whole. Steps should be numbered with the current position visible (clear progression), state should be explicit and not implicit, decision points should leave the user in control, finished and pending work should be shown (progress indication), and failures should be handled gracefully (error recovery).

The "Rollback on Failure" pattern shows one form of error recovery. Using the !` syntax for Bash execution and placeholder script names, it first records the previous version with !`current-version.sh` and then deploys:

```markdown
!`deploy.sh`

if [ $? -ne 0 ]; then
  DEPLOYMENT FAILED

  Initiating automatic rollback...
  !`rollback.sh`

  Rolled back to previous version.
  Check logs for failure details.
fi
```